**Configuring the expected issuer without guessing from the host**

Filling in an expected issuer of `https://auth.claude.com` seems natural, since that host sends the browser back to your app. With that setting, legitimate Sign in with Claude (beta) callbacks and ID tokens would fail to match. The correct string is `https://identity.anthropic.com/users`. Compare it exactly with the callback's query parameter after URL decoding, and again with the claim in the ID token that Anthropic signs. Both the parameter and the claim are named `iss`.